# Paying for latency measurements on the Claude API

A latency change, such as a different model or a new caching setup, can only be judged by timing it, and a timing run against the live Claude API is billed like any other traffic. The `/claude-api latency-optimize` workflow, which guides Claude Code through shortening an application's wait, therefore treats measurement as a purchase that has a price tag before it starts.

That price comes from two inputs. The first is token counts, taken from the application's logs or read out of the code that builds its requests. The second is current Claude API pricing, fetched at the time rather than recalled. Together they give an expected cost, and a figure labeled "estimated" is good enough for a first answer.

The estimate goes to the user, and no billed request is sent until they agree. When an investigation needs several runs, the workflow asks for a single budget that spans all of them instead of returning for permission before each one. A user who says no, or says nothing, still gets an analysis, but it rests on estimates alone.

Approval settles how much may be spent, and a separate check settles which credential and endpoint the run uses. The shell in which Claude Code works may contain Claude Code's own credential and base URL, which need not be the ones the application uses. Before a run starts, the workflow names the credential variable and the base URL it will use, after comparing both with the application's own configuration or code. That statement shares one line with what will run, how many requests it makes and roughly how long it takes.